**The three checks for a silent `@Claude` mention**

Claude Tag troubleshooting has an ordered set of three checks for an `@Claude` mention in Slack that gets no reaction and no reply:

1. Is the Claude app installed in this workspace?
2. Is Claude in this channel?
3. Is Claude Tag turned on for this channel?

Total silence has several possible causes, and running the checks in this order separates them.